Sofia is a computer science student writing a report on moving Python code to TypeScript. She is curious how a team might test the translation of a lookup table whose entries are functions to call. One recorded case comes from Anthropic's code-migration-kit-with-claude-code. Its first dogfood run, preserved under examples/run1-toml, migrated the toml 0.10.2 library and used encoder.py as the stress-test file. Among the reasons given in selection.md is a dispatch table named dump_funcs, found at lines 135-141 of encoder.py. That table let the stress test check two mappings: the mapping from a Python dict to an object, and the function-map mapping. The note puts it as "tests dict->object + function-map mapping". Sofia can cite dump_funcs as one of four points in the score rationale that favored encoder.py.